The executive director of a small humanitarian group wants to use AI responsibly but is unsure where to start. A trustee suggests approving one tool and then letting every team use it for anything.

Anthropic's "Claude for Nonprofits" Q&A put this question to Nayid Orozco, AI Solutions and Delivery Manager at Prosper Global, which ran a 13-team Claude pilot. Orozco's advice is to start small and bounded, and to put data protection first rather than last. Orozco also advises doing a privacy impact assessment for each real use case before scaling it, "because the risk lives in the use case, not in the tool."

Applied to the trustee's proposal, that reasoning means a single approval of the tool does not settle the matter. The director would choose a small, bounded use, assess it, scale it only afterward, and repeat the assessment for the next use.